**Style guide entry: writing prompts that invite simultaneous tool calls**

*Scope.* This entry is for anyone who writes prompt text for a Claude API feature with tools. A parallel tool call is one of several calls that Claude returns in the same response. Targeted prompting makes such calls more likely on all Claude models, and writers have two places to apply it: specific user messages and the system prompt.

*User messages: merge the requests.* Do not ask for one item and then tack on another.

| Avoid | Prefer |
|---|---|
| "What's the weather in Paris? Also check London." | "Check the weather in Paris and London simultaneously." |

*User messages: say it directly when useful.* An explicit request is also fine, for example "Please use parallel tool calls to get the weather for Paris, London, and Tokyo at the same time."

*System prompt: keep the framing sentences exact.* For Claude 4 and later models, the stronger system prompt is a block inside `<use_parallel_tool_calls>` tags, recommended if the default isn't sufficient. Editors can recognize an intact copy by its first and last lines. It begins:

```text
For maximum efficiency, whenever you perform multiple independent operations, invoke all relevant tools simultaneously rather than sequentially. Prioritize calling tools in parallel whenever possible.
```

It ends:

```text
Err on the side of maximizing parallel tool calls rather than running too many tools sequentially.
```

Between those two parts sit examples about reading files and running read-only commands in parallel.

*Claims in product copy.* Describe these prompts as increasing the likelihood of parallel calls. Avoid wording that promises a particular number of calls per response.